**Q: We push our Claude Desktop on third-party (3P) config through MDM. I assumed the Claude in Chrome extension would work once it's installed. Correct?**

A: No. In Claude Desktop on 3P, Claude in Chrome, Anthropic's browser extension for Google Chrome and Microsoft Edge, is available only to organizations managed from the Enterprise Admin Console. The extension relies on the work-account sign-in to Claude Desktop, and only those organizations use that sign-in.

When the configuration comes from MDM, as yours does, or from a local file or a bootstrap server, use the built-in browser instead. It gives tasks and Code sessions a **Browser** pane where users can open and sign in to sites and where Claude can work with pages.